Random identifiers seemed harmless to the developer of a comic script formatter, who generated a fresh one for each report sent back after a file change. She also passed only the file name into her handler, which then lacked the rest of the request.

Both habits disappear with the standard Python SDK pattern for Claude's text editor tool, `str_replace_based_edit_tool`. Given a Messages API `response` and a developer-written function `handle_editor_tool` that runs the requested command:

```python
for content in response.content:
    if content.type == "tool_use":
        result = handle_editor_tool(content)

        tool_result = {
            "type": "tool_result",
            "tool_use_id": content.id,
            "content": result,
        }
```

The loop skips text blocks and acts on `tool_use` blocks, which are Claude's operation requests. The handler receives the entire block, so it can read everything in `input`. The block's own `id` is copied into `tool_use_id`, which ties the result to the call that it answers.